**Decision guide: which Zoom report endpoint to call**

Developers using the partner-built Zoom plugin from the GitHub repository anthropics/knowledge-work-plugins can find Zoom's reporting endpoints in `skills/rest-api/references/reports.md`, the Reports reference of the plugin's rest-api skill. It covers Zoom REST API access to meeting statistics, usage reports and analytics data. The questions below lead to the endpoint that the reference lists for each report.

**Is the question about the details of one meeting?** Call the Meeting Details Report and place the meeting's identifier in the path.

```bash
GET /report/meetings/{meetingId}
```

**Is it about who took part in one meeting?** The Meeting Participants Report uses the same path with an extra segment.

```bash
GET /report/meetings/{meetingId}/participants
```

**Was the event a webinar?** Participants of a webinar have their own endpoint, the Webinar Participants Report, which takes a `webinarId` where the meeting reports take a `meetingId`.

```bash
GET /report/webinars/{webinarId}/participants
```

**Does the question concern active and inactive hosts?** The Active/Inactive Host Report needs no meeting or webinar identifier in its path.

```bash
GET /report/users
```

**Is the goal usage by day?** That is the Daily Usage Report at `GET /report/daily`, which must be called with the required query parameters `year` and `month`.

Words in braces, such as `{meetingId}` and `{webinarId}`, are placeholders that the caller replaces with the identifier of the actual meeting or webinar.